Diego built a language-practice bot on the Claude API over a weekend. His key is pasted into the script, the bot loses track of what the learner said earlier, replies appear only after a long blank wait, and his code struggles to parse the free-form answers.

These problems line up with skills taught in the Claude Academy course "Building with the Claude API." It teaches setting up and authenticating with the Anthropic API, including API key management and request configuration. It teaches single-turn and multi-turn conversations with proper message formatting and context handling, the topic behind his forgetful bot. It also teaches configuring system prompts and controlling model behavior with temperature, response streaming, and structured output formats; the last two relate to his blank wait and his parsing trouble.

The course expects Python proficiency and is marked as retiring soon.